**How do I wait for a human reviewer without keeping a connection open?**

*So my Managed Agents app pauses for a person to approve things, and right now I hold the stream open the entire time they're thinking. That feels wrong for production.*

Switch to webhooks. Streaming is convenient in development, but an HTTP connection held open during human review doesn't scale and doesn't survive process restarts. Register a webhook in the Console that fires on `session.status_idled`, the signal that the agent is either finished or waiting on a tool result. When it fires, your server inspects the events and puts any pending escalation in front of a reviewer. Managed Agents also has a `session.budget_reached` webhook.